Back in 2024, Amara ran a recipe site and called a Claude 3-era model through the Messages API to produce ingredient lists. She wanted every reply to open the same way, and she had been trimming the beginning of each answer with string code.

Pre-filling suited her goal. With this technique, the developer writes the start of Claude's reply: text placed in the `content` parameter of a message with the `"assistant"` role pre-fills the response, which shapes or guides the output. After her user message, Amara would add a message like this:

```json
{"role": "assistant", "content": "Ingredients:"}
```

The technique is described in the evaluation log of the Claude Cookbook guide "Retrieval augmented generation", published July 2, 2024. That log was written for Claude 3-era models and the documentation of that time, so it speaks only to those models.